# Questions about empty fields on Compliance API remote sessions

Remote sessions are Cowork sessions that run in Anthropic-managed cloud environments, listed by `GET /v1/compliance/apps/sessions/remote`. Several of their fields can be absent or null for reasons that are easy to misread.

**Why does an entry contain no conversation text?**
The list endpoint returns metadata about each session and nothing more. Transcripts come from the messages endpoint.

**Does a null `scheduled_task_id` mean that no scheduled task was involved?**
No. Null says that no task is recorded, which can be the case even when a task started the session or ran in it. When the field is set, it holds the `trig_`-prefixed ID of the task whose run started the session, and that task may no longer exist.

**Why is `scheduled_task_trigger` null on every listed session?**
The list endpoint never fills it. The field is set only on sessions returned as the user's chat, and is otherwise null when not known. It tells what began the task's run: `scheduled` for its schedule, `github_event` for a GitHub event, `api` for a call to the task's endpoint, or `on_demand` for a request to run it now. Further values may be added.

**Can a null `slack` object be read as "never used in Slack"?**
It cannot. The object, which identifies a Claude Tag session's Slack conversation, is null when `product_surface` is anything other than `claude_tag`, when no conversation is recorded, and for every session while the list is not narrowed to the products that it serves. On the messages endpoint it is null in all cases.

**Will `updated_at` advance when `slack` changes?**
Not for that reason alone. The object can change or turn null during the session's life without moving `updated_at`.